**`503` on plugin and repository requests**

A `503` returned for a change to a Claude Tag Bundle affects the Activity Feed differently for plugins and for repositories. With plugins, the request might record no event at all. With repositories, it can record an event whose list of repository changes is empty. In either case the feed might not match what was stored, so read the Bundle's plugin list or repository lists. The Claude Tag API is a beta limited to Claude Enterprise organizations.